**How do I change which workspaces a Claude API telemetry destination covers? Ours lists around 800 of them.**

Normally you send `workspaces` to `POST /v1/organizations/telemetry_destinations/{destination_id}`. It sets the new workspace scope, meaning the workspaces whose spans the OpenTelemetry destination receives, in the same form as on create. The field can't be `null`.

Your list size is the obstacle. While a destination's list holds more than 750 workspaces, the Claude API refuses an update that changes the scope's type or sends `workspace_ids`. At about 800 workspaces, both kinds of change are rejected. If you omit `workspaces` from an update, the stored scope stays as it is.